**Q: Sometimes Claude answers right in the chat and sometimes the answer opens in a side window as an artifact. How does it decide?**

Claude makes an artifact, the separate window beside your conversation, when the content meets four criteria:

- It is significant and self-contained, which typically means more than 15 lines.
- It makes sense by itself, with no need for extra context from the conversation.
- You will probably want to edit it, iterate on it, or reuse it outside the chat.
- You are likely to look at it or use it again later.

The 15-line figure is a typical size, and the other criteria matter alongside it. A small interactive tool you'll keep refining fits all four, while a brief reply that depends on the surrounding discussion does not.